`.claude-plugin/plugin.json` is the manifest that a Claude for Government plugin package is laid out around. It is a JSON object, saved as UTF-8 without a byte-order mark. Two fields are required, `name` and `version`, and a short `description` should be added. The `name` becomes the plugin's identity everywhere it appears. It can be up to 64 characters of lowercase letters, digits, hyphens and underscores, and it must begin with a letter or digit.

```json
{"name": "acme-skills", "version": "1.0.0", "description": "Agency writing skills"}
```